Before coding a loop for a crossword-publishing site's build agent, a developer wants one complete request showing a slow test run from start to finish.

Async tools on the Claude Messages API follow five messages: the task, the slow call, a result with `status: "running"` that keeps the call open, text plus a `wait` call, and results for both calls.

```json
{
  "model": "claude-opus-5-6",
  "max_tokens": 16000,
  "tools": [
    {
      "name": "run_tests",
      "description": "Run the test suite of one package. A run takes minutes.",
      "input_schema": { "type": "object", "properties": { "package": { "type": "string" } }, "required": ["package"] }
    },
    { "type": "wait_20261101", "name": "wait" }
  ],
  "messages": [
    { "role": "user", "content": "Run the tests of the api package and tell me what failed." },
    { "role": "assistant", "content": [
      { "type": "tool_use", "id": "toolu_01", "name": "run_tests", "input": { "package": "api" } }
    ] },
    { "role": "user", "content": [
      { "type": "tool_result", "tool_use_id": "toolu_01", "content": "Started job 12. The tests are still running.", "status": "running" }
    ] },
    { "role": "assistant", "content": [
      { "type": "text", "text": "The tests are running." },
      { "type": "tool_use", "id": "toolu_02", "name": "wait", "input": {} }
    ] },
    { "role": "user", "content": [
      { "type": "tool_result", "tool_use_id": "toolu_02", "content": "A result arrived." },
      { "type": "tool_result", "tool_use_id": "toolu_01", "content": "227 passed, 1 failed: test_login" }
    ] }
  ]
}
```

This is the third request; the second has the same `tools` and the first three messages. Claude Opus 4.8 and newer models support the feature. The loop must be hand-written, since the SDK's tool runner doesn't support async tools.